Some model gateways look for a bare key in a header of their own, such as `X-Gateway-Key`. A self-hosted Claude Managed Agents server using the `gateway` provider sends that form when you change only the header name, because headers other than `Authorization` get no scheme word by default. With nothing changed, the credential travels as `Authorization: Bearer <credential>`. The header name comes from `inference.credentials.send_as.header` (`CMA_INFERENCE__CREDENTIALS__SEND_AS__HEADER`), and the word before the credential comes from `inference.credentials.send_as.scheme` (`CMA_INFERENCE__CREDENTIALS__SEND_AS__SCHEME`).